**Q: People are often a little late to calls. What should an OBF-based Zoom bot do while its user hasn't arrived?**

It should retry. An OBF (On-Behalf-Of) token needs the authorizing user in the meeting, so the Zoom plugin's bot-authentication reference recommends retry logic. Its `joinWithRetry` example calls `ZoomMtg.join` up to 5 times by default, waits 3 seconds after each `MEETING_FAIL_AUTHORIZED_USER_NOT_INMEETING` error (returned by Meeting SDK v6.6.10+), and rethrows any other error without retrying:

```javascript
async function joinWithRetry(joinOptions, maxRetries = 5) {
  for (let i = 0; i < maxRetries; i++) {
    try {
      await ZoomMtg.join(joinOptions);
      return; // Success
    } catch (error) {
      if (error.code === 'MEETING_FAIL_AUTHORIZED_USER_NOT_INMEETING') {
        console.log(`User not in meeting yet. Retry ${i + 1}/${maxRetries}`);
        await sleep(3000); // Wait 3 seconds
      } else {
        throw error; // Different error, don't retry
      }
    }
  }
  throw new Error('Max retries exceeded - user never joined meeting');
}
```